**Recognizing a full-disk login failure in `claude -p` or Agent SDK output**

A full disk or exhausted disk quota can block Claude Code from refreshing a login. Interactive sessions report this with a line starting `Could not refresh your login`, but Agent SDK programs and commands run in non-interactive mode with `-p` get different text. In their output, look for `Failed to refresh OAuth token: the disk that holds the Claude Code config directory (~/.claude by default), or your disk quota on it, is full. Delete files you no longer need on that disk and retry; signing in again won't help`.